Kenji, a junior platform engineer, inherits a spreadsheet of Slack channels whose Claude data should be cleared. One column has names like `#launch-planning`, another has strings beginning with `slch_`, and he is unsure which one belongs in the request.

The second column is the right one. The Claude API's beta Remove Slack Channel endpoint for Claude Tag takes a single path parameter, `id`, a string holding the channel's identifier, and that identifier starts with `slch_`. It fills the last segment of the path:

```
DELETE /v1/organizations/claude_tag/slack_channels/{id}
```

Kenji can have his script skip any row whose value lacks the `slch_` prefix. He should also match each identifier to the intended channel before sending, because the settings, sessions, memory, routines and artifacts that the removal deletes cannot be restored.